A customer-managed encryption key (CMEK) that is already attached to an organization is not proof that Access Transparency is on. Access Transparency records human views of covered content by Anthropic personnel, and attaching a key can turn it on, but an organization with an existing key might still have it off. To find out, the organization contacts its Anthropic account representative.